An HR admin at a dental group has three changes to make to amounts taken out of employees' pay: one to add, one to adjust and one to stop. Her company runs on Justworks, and she wants to know whether Claude's connection to it includes anything for that work.

The Justworks Official MCP Server, listed in the Claude marketplace, connects a Justworks account to Claude and includes five deduction tools: create_deductions, update_deductions, cancel_deductions, list_deductions and list_deduction_types. Going by their names, the first three line up with her three tasks: create_deductions for the new one, update_deductions for the adjustment and cancel_deductions for the one that ends. The other two, list_deductions and list_deduction_types, are listing tools. Deduction information is one of the categories the server's listing says HR admins can access once their Justworks account is connected.